**My understanding is that variance-commentary only compares actuals to budget on the P&L. Am I missing anything?**

Its scope is wider on both counts. The variance-commentary skill in the Month End Closer plugin, listed in the Claude marketplace, covers balance-sheet lines as well as profit-and-loss (P&L) lines, and it makes two comparisons: current period against prior period, and current period against budget. What it writes is flux commentary, an explanation of the change in a line. That commentary is written for every P&L and balance-sheet line over threshold, and it explains the driver of the movement from the underlying activity. The skill is meant for the month-end close package.